**Claude Fable and Claude Mythos: structured outputs with a customer-managed key**

Claude Fable and Claude Mythos models lose structured outputs in one configuration: the organization operates under Enterprise Frontier Safeguards zero data retention (EFS ZDR, in beta) and uses a customer-managed key. Structured outputs are the Claude Messages API feature that works from a JSON schema you supply. Their general ZDR rating is "Yes (qualified)", since only that schema is cached, for up to 24 hours since last use, but the key turns the feature off for these two model families.